One failed response can fit more than one retry rule, so precedence settles what the client does. A 503 that also carries `x-should-retry: false` is not resent, because that header is checked first. Next come timeouts and 5xx responses, which are resent with backoff. Last is 429: pause for `retry-after` seconds or longer, resend, and back off when another 429 follows. Claude Enterprise organizations apply this first-match order to non-200 results of the Compliance API's Delete project endpoint on projects in claude.ai's new projects experience.